**Reference sheet: tools in the Type plugin for Claude**

Type, which its Claude marketplace listing calls a shared workspace where teams build on each other's AI work, is offered as a plugin under the tagline "Bring your team's context, tools, and work to Claude." The listing says that, with the plugin, Claude can create and update shared documents, build apps and dashboards, and set up recurring workflows in the user's Type workspace. It also names the plugin's tools, grouped here by prefix.

App tools (sixteen names):

```
type_apps_checkout
type_apps_deploy_development
type_apps_get_access
type_apps_get_build
type_apps_get_publish_approval
type_apps_list
type_apps_logs
type_apps_prepare
type_apps_publish
type_apps_publish_first
type_apps_resolve
type_apps_resolve_session
type_apps_save_source
type_apps_scaffold
type_apps_set_access
type_apps_share
```

Authentication tool (one name):

```
type_auth_status
```

Automation tools (three names):

```
type_automations_history
type_automations_status
type_automations_test
```

Channel tools (four names):

```
type_channels_archive
type_channels_create
type_channels_list
type_channels_merge
```

All of these names begin with `type_`, followed by a word for the area (`apps`, `auth`, `automations` or `channels`) and then the rest of the name. The app group is the largest of the four. Several of its names are easy to confuse: `type_apps_publish`, `type_apps_publish_first` and `type_apps_get_publish_approval` are three separate tools, `type_apps_resolve` is separate from `type_apps_resolve_session`, and `type_apps_get_access` is separate from `type_apps_set_access`. The word `channels` corresponds to Channels, one of the two units, along with Spaces, in which Type keeps a team's work organized.